**The bundled dataviz skill in Claude Code 2.1.336**

The dataviz skill that comes bundled with Claude Code was updated in two ways in version 2.1.336. When a chart is drawn from made-up values, the skill marks it as simulated, and the mark goes on the chart itself. The other update concerns bars: the label at the end of a bar is kept to one number.